"Which of these forty rules can go?" asks a developer who inherited a Claude-powered agent that migrates database schemas. Its scaffold instructions, the standing directions on how to work, demand plans, rereads and test runs. She intends to delete whatever sounds excessive.

An engagement census should come before any edit. The census is a count, taken from transcripts the app has already produced, of the artifacts each instruction demands. Typical things to count are plan-file writes, forced reasoning blocks, capped or repeated reads, per-edit suite runs and narration phrases.

She lists each instruction beside the trace it would leave, tallies those traces across the saved runs, and subtracts the prompt's own occurrences of each marker. Prompt cost on Claude scales with the actions a prompt triggers, so the tally shows which instructions produce work and are therefore candidates for real savings.